The `type` field tells the Claude Messages API where an Agent Skill comes from. It appears in each entry of `container.skills` and takes one of two values. With `anthropic`, the entry refers to a pre-built Skill that Anthropic maintains. With `custom`, it refers to a Skill that a developer uploaded. Agent Skills are folders of instructions, scripts, and resources that extend Claude. One Python SDK entry of each kind:

```python
{"type": "anthropic", "skill_id": "pdf"}
{"type": "custom", "skill_id": "skill_01AbCdEfGhIjKlMnOpQrStUv"}
```